**Why a channel value beside `bootstrapUrl` doesn't take effect**

A bootstrap server's response replaces the value written in the profile that sets `bootstrapUrl`, so a Claude Desktop update channel placed in that profile is overridden and should be returned by the server instead. One case comes first: a device whose MDM (mobile device management) profile contains only app-behavior keys takes the channel in that profile, regardless of any bootstrap server or admin console. Setting it only where the device doesn't read it leaves the default, `stable`. These placement rules apply to the `releaseChannel` key.